**`session.status_idle` and its `event_ids` list after a reconnect**

`session.status_idle` carries `stop_reason.event_ids`, and on the most recent such event that list names the calls a paused Claude Managed Agents session needs answered. A reconnecting client works through it with two exclusions: calls whose thread has terminated, and calls that already show a result the client didn't send. Async tools are the exception to its completeness, because a waiting call might be missing from the latest idle event.